**Q: Why does Claude Desktop on 3P download a list of models from Anthropic, and can we serve it ourselves?**

That download is the signed model catalog, which Claude Desktop on third-party (3P) uses to label the model picker. It's fetched by default.

You can serve it yourself: set the managed-configuration key `modelCatalogUrl` to a mirror inside your network. Alternatively, set `modelCatalogEnabled` to `false` to stop the request. Either option ends this connection to Anthropic.

One exception applies. The Enterprise Admin Console has neither key, so you can't turn off or redirect the model catalog there.